**I assumed the cron string for my scheduled email-agent listener goes in its `config` export. Which field is it?**

There isn't one. In the email-agent demo (anthropics/claude-agent-sdk-demos), listeners are TypeScript scripts that react to events, and their `ListenerConfig` has only `id`, `name`, an optional `description`, `enabled` and `event`. For a time-based listener, the config just declares `event: "scheduled_time"`. The cron schedule itself is left to the scheduler implementation.

The "Daily Morning Summary" example shows the split. Its config carries no schedule, and a comment says where the expression belongs:

```typescript
export const config: ListenerConfig = {
  id: "daily_summary",
  name: "Daily Morning Summary",
  enabled: true,
  event: "scheduled_time"
};

// Schedule this with cron: "0 9 * * *" in scheduler configuration
```

Put `"0 9 * * *"` in the scheduler configuration to set when that listener runs.